Read-only, non-destructive, idempotent and open-world: a user search tool is annotated this way in the Python MCP Server Implementation Guide from the mcp-builder skill in `anthropics/skills`. The values are `"readOnlyHint": True`, `"destructiveHint": False`, `"idempotentHint": True` and `"openWorldHint": True`, alongside `"title": "Search Example Users"`. All five go in the `annotations` argument of `@mcp.tool(name="example_search_users", annotations={...})`, the FastMCP decorator that registers the function as a tool. Beneath it sits an `async def` with one validated Pydantic input argument and a `str` return type, `example_search_users(params: UserSearchInput) -> str`.